An administrator who finds a tunnel from the research preview in a Claude Enterprise organization can expect it to go on serving. Moving it to the current release starts with four questions. Has the organization been granted access to MCP tunnels? Was a Tunnels API key used at install time? Does the IP allowlist cover the install? Is a Beta token present? Together these questions make up the checks for upgrading an MCP tunnel from research preview in claude.ai, and they come ahead of the upgrade or replacement itself.